Several hours into refactoring a billing service, Amara sees `You've hit your Sonnet limit` in Claude Code. Her conversation is long, with many files already read, and she wants to know what changing models will involve before she does it.

Running `/model` and picking a model outside the Sonnet family will let her continue, since that limit covers only Sonnet requests. The same holds for the Opus limit and the Opus family.

There is a side effect. Each model has its own prompt cache, the stored copy of conversation content that later requests can reuse. The model she switches to can't use the cache built up for Sonnet, so the next request re-reads the whole conversation with no cache hits. Amara can weigh that full re-read against waiting for the reset time shown in the message.